Each deployed within a week, specialist agents run in five areas of one company: engineering, product, sales, marketing and finance. Anthropic reported this on September 28, 2026 as an example of how teams use Claude Managed Agents, its API suite for building and deploying agents at scale. The company running those agents is Rakuten.